A user of Claude Desktop on Claude for Government may want a simple Chat conversation to draw on preferences or decisions noted in earlier sessions of a project. Holding the conversation inside that project makes this possible, because Chat conversations in a project can read the short notes that the project carries from session to session. Those notes are called the project's memory.